**OAuth credential and static bearer token: the MCP options in a vault**

OAuth credentials and static bearer tokens are the two ways that a Claude Managed Agents (beta) vault stores MCP authentication. A vault is a store of credentials that Anthropic manages for the developer. The OAuth form comes with auto-refresh, meaning that it is refreshed automatically. The bearer token form is static, a fixed token. Either form reaches a session once the vault holding it is attached through `vault_ids`.